For creating and managing live streams on more than 30 destinations without leaving Claude, the Claude marketplace offers a dedicated plugin called Restream. A destination here is a streaming platform, and YouTube, X, LinkedIn and Twitch are the examples given. Anyone looking for the plugin can find its entry at claude.com/marketplace/plugins/restream, where it can be added to Claude.